**Seeing retries in the data instead of on the bill**

A team evaluating a Claude API application may want to know how many attempts were actually run compared with how many were scored. It also wants latency numbers that leave out retries, because otherwise whichever variant met more transient errors appears slower. Both needs depend on knowing, for each result, how often the runner had to try. The harness supplies that by recording an attempt count on each result row, which puts "attempts run vs attempts scored" in the results themselves.